A landscaping company owner named Dev is letting Claude prepare an offer for a crew lead. His worry is simple: could the candidate receive the letter while he is out on a job, before he has read it?

Under the job-post-builder skill in Anthropic's Small Business plugin, that is ruled out by what the skill calls its hard rule for DocuSign routing: "The envelope is saved as a draft and never sent." The envelope is the DocuSign item that carries the offer letter to its signer. Phase 6 does not advance past "Save as draft" until the user explicitly confirms two things: that they have reviewed the envelope, and that they want it sent.

The skill gives its reason directly. An offer letter that reaches a candidate before the owner has read it is not recoverable.